The whiteboard at a small film-subtitling shop shows a single box labeled "AI does it." The founder wants an autonomous assistant to fix subtitle timing, and the engineer has to turn that box into a sprint plan.

Claude Managed Agents (beta) supplies the breakdown, since it is built on four core concepts:

- **Agent:** the model, system prompt, tools, MCP servers, and skills.
- **Environment:** the configuration for where sessions run, either an Anthropic-managed cloud sandbox or a self-hosted sandbox.
- **Session:** a running agent instance within an environment, performing a specific task and generating outputs.
- **Events:** the messages exchanged between the application and the agent.

The basic workflow gives the tickets their order. The engineer creates an agent for subtitle work, sets up an environment, starts a session for one film's timing job, and streams the agent's responses into the shop's tool.